**Many small helpers under one big agent**

A developer has built an agent that prepares event-planning briefs. It hands off dozens of small chores to helper agents, such as condensing a venue listing or pulling dates from an email. All the helpers run on the same large model, and both the wait and the bill keep growing.

Those helpers are subagents, and subagent tasks are one of the example uses for Claude Haiku 5.5. It is the suggested starting model when the need is the lowest latency and price. Its other example uses are real-time applications, high-volume intelligent processing, and cost-sensitive deployments needing strong reasoning.

The developer switches the helpers to Claude Haiku 5.5, tests them thoroughly on real venue listings and emails, and evaluates whether the results meet requirements. An upgrade follows only if a specific capability gap appears.